A Claude project is a knowledge hub: it stores reference materials that Claude draws on across every conversation inside it. Example uses include a customer hub, a research buddy and a feedback generator. In each case the project's role is to hold the information Claude needs to understand the work. A customer hub, for instance, could have customer profiles uploaded to its knowledge base, ready for any chat that takes place within that project.